A computer science student, Marek, likes to know the whole procedure before he starts one. He has finished editing the starter agent in the StockPilot workshop and wants to see what will happen, and in what order, when he asks Claude to help him hand it in.

The submit-solution skill in the GitHub repository anthropics/cwc-workshops gives Claude five steps:

1. Ask the attendee about their experience, before touching git.
2. Show them what they are submitting: the diff of the starter agent and their final eval score.
3. Commit and push on a solution branch.
4. Open the pull request with the feedback in its body.
5. Confirm by giving them the pull request URL and thanking them.

The first two steps supply the material for the fourth, because the body is filled in from Marek's answers, his diff and his score.